**Q: My `kubectl port-forward` to the self-hosted Claude Managed Agents server failed because something else has port 8400. Can I drop the `--address` flag or just carry on?**

Do neither. The failure is useful: with `--address 127.0.0.1`, the command refuses to run when another program already holds the port. If you continued anyway, that program could read the keys you send to it. Free the port first, then run the command again:

```bash
kubectl -n cma-server port-forward --address 127.0.0.1 svc/cma-server 8400:8400
```

Once the forward is running, reach the server at `127.0.0.1`, not `localhost`, and do the rest of your work in a second terminal. The names in this command are those of a new install. If your server values file has `earlierNames: true`, the Service is named `cma-onprem`.